**How would I notice an event that's in the log but missing from my Activity Feed?**

Inclusion proofs won't reveal it. In the Access Transparency transparency log (beta), an inclusion proof speaks for an event you were served, showing that it sits at its position under a signed checkpoint. It does not by itself prove that the feed listed every leaf, or entry, that the log holds. To get the complete set of committed events, read the log's entry bundles, which contain every leaf, and compare them with what the feed gave you. Allow for timing when you compare: the log is written before the feed serves an event, so a very recent entry can briefly exist in the log alone without being a discrepancy.